# Questions and answers: problem counts and caveats in Claude's SWE-bench Pro results

Anthropic reports internal cost and score measurements for Claude models on a 482-problem subset of SWE-bench Pro, a public software engineering benchmark.

**Why do some comparisons cite 478 problems?**

Claude Opus 5.5 and Claude Sonnet 5.5 ran on a version in which the grading containers could reach nothing beyond internal package mirrors. Four problems fell out as a result. One has a test that requires a live website, and three have reference solutions that fail in that environment.

**What did Claude Fable 5.1 achieve on those 478?**

Its solve rate was 92.3%, and each solved task cost $1.19 USD. Both numbers come from one run at the model's default effort, the setting that trades cost for intelligence.

**Why does Claude Fable 5.2 use 463 problems?**

Its grading containers had no network access, and the reference solution fails on 15 of the 478 problems under that condition. Anthropic ran it once at `low` and once at `high`.

**Are the Claude Fable 5.2 comparisons like for like?**

They are matched on the problem set and not on the grading setup, since the Claude Fable 5.1 and Claude Opus 5.5 figures shown alongside were graded with network access. The Claude Fable 5.2 costs are estimates: the metering rules were applied to per-attempt token totals, not to individual requests.

**Could models have seen these tasks in training?**

Yes, and a model judge flagged strong signs of recall on some problems. When Anthropic dropped them and recounted its comparisons, no comparison reversed and no tie was broken. Score gaps changed by less than 2 points, and the largest change in any cost ratio was no more than 11% of its value. Models might also have seen the problems that were not flagged, so the recount leaves a recall effect possible.